**`agent.thinking` holds no reasoning text**

Despite its name, `agent.thinking` in Claude Managed Agents does not deliver what the agent is thinking. The event is a progress signal: it tells the client that thinking is under way and leaves the thinking content out. Its neighbor `agent.message` is the event that has something to read, namely the agent's text output. Code that tries to pull reasoning out of `agent.thinking` events finds none there, so those events serve only to show that the agent is busy.